Returning to a Claude Code conversation by a name of one's choosing became possible on December 10, 2025. From a terminal, `claude --resume <name>` reopened it; from the REPL, Claude Code's interactive prompt, `/resume <name>` did the same. The name itself was set with `/rename`. On the `/resume` screen, pressing P previewed a session, pressing R renamed one, and forked sessions appeared grouped. All of this shipped in Claude Code 2.0.64, which introduced the naming feature as named session support.